# Which URL and credentials create a skill version on your platform?

Create Skill Version is the beta method that uploads a new version of an existing skill. It can be called on the Claude API, Claude Platform on AWS, Google Cloud (Anthropic managed) and Microsoft Foundry. In curl, all four requests send `Content-Type: multipart/form-data` and `anthropic-version: 2026-10-21`, and attach files with `-F 'files[]=@/path/to/file'`. The address and the authentication are what change.

**You call Anthropic directly (Claude API).** Post to `https://api.anthropic.com/v1/skills/$SKILL_ID/versions` with `Authorization: Bearer $ANTHROPIC_API_KEY`.

**You use Claude Platform on AWS.** The region is part of the hostname: `https://aws-external-anthropic.$AWS_REGION.api.aws/v1/skills/$SKILL_ID/versions`. Send `Authorization: Bearer $ANTHROPIC_AWS_API_KEY`, and name the workspace in a header, `anthropic-workspace-id: $ANTHROPIC_AWS_WORKSPACE_ID`.

**You use Google Cloud (Anthropic managed).** The project and the workspace both appear in the path:

```
https://claude.googleapis.com/v1/projects/$ANTHROPIC_GOOGLE_CLOUD_PROJECT/locations/global/workspaces/$ANTHROPIC_GOOGLE_CLOUD_WORKSPACE_ID/invoke/v1/skills/$SKILL_ID/versions
```

The bearer token comes from the gcloud command line: `Authorization: Bearer $(gcloud auth application-default print-access-token)`.

**You use Microsoft Foundry.** The resource name leads the hostname: `https://$ANTHROPIC_FOUNDRY_RESOURCE.services.ai.azure.com/anthropic/v1/skills/$SKILL_ID/versions`. Authenticate with `api-key: $ANTHROPIC_FOUNDRY_API_KEY`.

| Platform | Authentication header | Workspace given in |
|---|---|---|
| Claude API | `Authorization: Bearer` | not in this request |
| Claude Platform on AWS | `Authorization: Bearer` | header |
| Google Cloud (Anthropic managed) | `Authorization: Bearer` | URL path |
| Microsoft Foundry | `api-key` | not in this request |

Microsoft Foundry is the only one of the four whose request uses no `Authorization: Bearer` header.